When a cinema's seat-map service times out, the ticketing assistant doesn't crash. Its Python function raised an exception, yet the loop kept going, and the developer wants to know what Claude was told.

This is the default behavior of the SDK's tool runner (beta), the helper that runs tools when Claude calls them. It catches an exception thrown by a tool and returns the error to Claude as a tool result with `is_error: true`. Claude can then respond to the failure.

What travels in that result is short. It carries the exception's message, and in Python the exception's type as well. The full stack trace is not included, so the message text is worth writing clearly, for example "Seat map unavailable for screen 4".

To halt on an error, Python code can call `runner.generate_tool_call_response()` in the loop and check the results before the runner sends them.